People reading a summary of their work tools care about what happened more than which tool it happened in. On that reasoning, a budget request from email, a template shared in chat and a document shared through cloud storage belong together under a single heading such as "Budget Planning", instead of being split into separate email, chat and storage lists. Organizing by topic or project rather than by source is the instruction that the digest skill of Anthropic's Enterprise Search plugin gives Claude.